# Troubleshooting Enterprise Frontier Safeguards storage

Enterprise Frontier Safeguards (EFS), in beta, provides Zero Data Retention (ZDR) to eligible organizations that use Claude's most capable models. It writes Sealed Safety Data to a bucket you own. These entries cover surprises around that bucket.

**We can't read what EFS wrote to our bucket.** This is expected. Sealed Safety Data holds prompts, responses and model reasoning, encrypted in Anthropic's format, and your team has no ability to read it regardless of who owns the bucket.

**Our workspace has no bucket. Is it on EFS?** No, since EFS requires your own bucket. If the workspace is on Anthropic-managed storage, Anthropic is storing encrypted copies of its prompts and responses, which places it outside EFS.

**Claude Opus 5.6 data isn't arriving in the bucket.** Check the platform. On Amazon Bedrock and on Claude Models on Google Cloud (Google managed), EFS might not write this model's data to your bucket. Eligible customers on either platform can qualify for ZDR on Claude Opus 5.6 with no bucket at all. On Google Cloud, a bucket alone is not confirmation: ask your Anthropic account team to confirm ZDR for this model before you rely on it.

**We assumed Files API uploads were covered.** They are not. EFS covers Messages API requests in a workspace configured for EFS, whichever model they use. Data that Claude Platform features store for their own use is excluded, even when a Messages API request is what involves the feature. Besides Files API uploads, examples include code execution containers, Batch API results and Claude Managed Agents sessions.